# Questions about keeping exact details in a Claude session summary

These answers describe `SESSION_MEMORY_PROMPT`, the summarizing prompt in the Claude Cookbook's "Session memory compaction" recipe for the Anthropic Python SDK and `claude-sonnet-4-6`. The summary it requests stands in for the earlier messages of a long conversation.

**Is "updated the config" an acceptable record of finished work?**
No. The Completed Work heading calls for specifics on each successful action: the thing created, modified or deleted, its exact file path, record ID, URL or name, and the values, configurations or settings applied.

**Where do details go that are needed later but belong to no single action?**
Key References collects them. It covers identifiers such as IDs, paths, URLs, names and keys; values such as numbers, dates and configurations; context such as background, constraints and preferences; and citations for sources mentioned in the conversation. Credentials are listed among the values, in redacted form.

**Which items must always be kept?**

```
<preserve-rules>
Always preserve when present:
- Exact identifiers (IDs, paths, URLs, keys, names)
- Error messages verbatim
- User corrections and negative feedback
- Specific values, formulas, or configurations
- Technical constraints or requirements discovered
- The precise state of any in-progress work
</preserve-rules>
```

**How much room does the summary have?**
Every section is supposed to stay under 500 words. Older content gets condensed so that recent content fits.

**What happens when there is still too much to keep?**
The prompt ranks four categories for retention. User corrections come first, errors second, active work third and completed work fourth. In a coding session, a user's "that's wrong because..." therefore outranks the account of a file edited successfully many turns ago.